# Plugins and Marketplaces in Claude Code

A developer who has built a good `.claude` directory, with skills, subagents and hooks, soon wants the rest of the team to run it. Copying the files from laptop to laptop works once, and after that everyone can only hope the copies stay in sync. A **plugin** is Claude Code's way of packaging a setup and moving it from one person to the next.

A plugin is a single installable unit with one version. It carries skills, subagents, hooks and MCP server configs, and it can also hold language server protocol servers, background monitors and themes.

Plugins resolve through a **marketplace**, which is a shared source. A team does best to add a private marketplace one time:

```
/plugin marketplace add your-org/claude-plugins
```

From then on, installs resolve through it, and discovery, version tracking and updates live in one place. The plugin's author has a part in this: versioning the plugin like any other dependency is what makes updates and version tracking work across a team.

Installing a plugin leaves the user's configuration intact, because the plugin's components run alongside the user's own. How they coexist depends on the kind of component:

- **Hooks stack.** When the plugin and the user each define a PreToolUse hook, both fire, and neither one replaces the other.
- **Skills, agents and commands are namespaced** under the plugin's name, so they never clash with the user's.

The namespace comes from `name`, the only required field in the plugin's optional manifest at `.claude-plugin/plugin.json`. Skills are invoked as `/plugin-name:skill-name`. In a plugin named `svg-splitter-review`, for instance, a skill runs as `/svg-splitter-review:<skill-name>`.